A product manager for a choir rehearsal app is writing a spec. The app shows the conductor alone, a grid of nine singers, or a grid of twenty-five, and she wonders how sharp each tile ought to be.

The Zoom plugin's HD Video Resolution guide, in Anthropic's knowledge-work-plugins repository, recommends a quality for each view:

| View type | Active speaker | Other participants |
|---|---|---|
| Speaker View | 720p or 1080p | 180p |
| Gallery (3×3) | 360p | 360p |
| Gallery (5×5) | 180p | 180p |
| Small thumbnails | 180p | 180p |

These recommendations stay within the Zoom Video SDK's concurrent HD limits, which the guide gives as two 720p streams and one 1080p stream. Her spec can give the conductor 720p or 1080p in Speaker View with everyone else at 180p, set the nine-singer grid to 360p throughout, and set the twenty-five-singer grid and any small thumbnails to 180p.